**A cleanup script for administrator keys**

Fatima keeps an inventory of her organization's keys with a PHP script. In mid-December 2026 she extended it to list administrator keys, sort keys by kind and owner, and remove the unused ones. After a later upgrade, the removal step has nothing left to call.

The history of the Anthropic PHP SDK explains this. Version 1.21.0 (2026-12-14) added reading, updating and deleting Admin API keys. It also added listing Admin API keys, filtering the API key list by type and principal, and the `key_type` field. One week later, version 1.24.0 (2026-12-21) removed the endpoint that deletes Admin API keys.

Only deletion was named in that removal. Fatima keeps the listing, filtering, reading and updating steps, and takes the delete call out of her script when running 1.24.0 or later.